On a construction site, foreman Pete attaches a walkthrough video in Claude for Android and asks Claude to put it in the project's connected storage app. He pockets the phone, and the upload never finishes. On another day he stops a send halfway and is about to repeat it.

Both cases involve file transfers with connectors, the beta feature that lets Claude send files to connected apps in chats on iOS, Android, desktop, and the web, and in Claude Code.

For the phone upload, Pete needs to keep Claude open on his screen and not let the screen turn off until the file has finished uploading. For a send that fails or that he stops, he should check the app before trying again, because the file may have arrived. If the video is already in the folder, there's nothing to resend.